Eighteen Python tasks won and only 2 lost was the result of a head-to-head comparison against Opus 4.8 on JetBrains's evaluations. Pass rates pointed the same way: 44.3% against Opus 4.8's 28.2%, a 16-point jump and the best Python figure in the JetBrains suite. Vladislav Tankov of JetBrains reported these numbers in an August 13, 2026 interview with Anthropic, and the model that produced them was Claude Fable 5.